"The time horizon of tasks that I can hand off to the model continues to grow," one early tester of Claude Opus 4.6 told Anthropic for an article dated February 9, 2026. For this tester, it was the first Anthropic model that felt like a true collaborator in everyday work, and he judged its instruction following to be significantly improved. These views belong to Ben Lafferty of Shopify's Assistants team.